**From table to explanation: how a hill-climb describes trade-offs**

Two artifacts describe the progress of an eval hill-climb on a Claude-powered app (`/claude-api hillclimb`). The status table gives measurements, and a summary paragraph gives reasons.

The table has a row per round, starting from round 0, the baseline. Its columns are round, change (one line), test, train, s/turn, out toks, tool calls, `$/run` and spend. A line underneath states the best round so far and the change to try next.

For rounds after the baseline, out toks, tool calls and `$/run` show a multiplier relative to baseline, with up or down markers on notable shifts. Take illustrative figures from a short run. A when-to-search rule lifted test from 0.62 to 0.70, and its tool calls cell read `4.2 (1.4×) (up)`. A round with `effort=medium` reached test 0.68 against the baseline's 0.62, cut s/turn from 19.8 to 11.2 and brought `$/run` from $2.60 to $1.40 (0.5×). The first change scored higher, and the second ran faster and cheaper.

Where these columns appear depends on the report. The full viewer's Summary tab (`report.html#tab=summary`) is the same table, sortable, with a diff drawer a click away. The lite report shows just the primary metric, so the markdown table has to supply the guardrail, perf, `$/run` and `spend` columns.

The reasons go in `narrative.md`, a model-authored running executive summary. To write it, read every round's `vN/change.md` rationale and `vN/summary.json` result, then produce one short paragraph that covers all harness changes so far. It says which variant leads and why, in terms of the changes: "v4 has the best recall, but v3's prompt tightening traded a little recall for precision and nets the higher overall score."